For `httpx.Client` and `httpx2.Client` to be the very same class inside an application, the fork has to be imported first, the alias applied second, and `httpx` imported last. Applications on the `anthropic` Python SDK 1.x, which runs on the `httpx2` fork, put this sequence ahead of everything else in the entry point. The middle step is `httpx2.alias_httpx()`, which is not for use in libraries.

```python
# top of the application's entry point
import httpx2

httpx2.alias_httpx()

import httpx

assert httpx.Client is httpx2.Client
```